The Product Hunt plugin for Claude includes a group of launch-related tools: `start_launch`, `open_launch_editor`, `prepare_launch_asset`, `submit_launch`, `update_launch` and `list_my_launches`. These six are among the 18 tools shown on the plugin's Claude marketplace page. That page says users can create and manage their own Product Hunt launches in Claude.